`/claude-api latency-optimize`, the latency workflow of the claude-api skill, takes changeable Claude Platform facts from a documentation page fetched in the current session. The facts covered are availability, parameters, headers, limits and prices. Neither memory nor the workflow's own guide is relied on for them. Where a freshly fetched page disagrees with the latency optimization guide, the fetched page wins.